Every morning a Ruby script has Claude (claude-opus-5-6) assemble a neighborhood newsletter from several event feeds. Some feeds break without anyone noticing, so the maintainer wants the script to check each round of lookups for failures.

Stepping the Ruby SDK's tool runner (beta), the helper that executes Claude's tool calls, one turn at a time makes the check possible. After `next_message` returns, the results sit at the end of `runner.params[:messages]`.

```ruby
loop do
  message = runner.next_message
  break unless message

  tool_results = runner.params[:messages].last

  if tool_results && tool_results[:role] == :user && tool_results[:content].is_a?(Array)
    tool_results[:content].each do |block|
      if block[:type] == :tool_result && block[:is_error]
        raise "Tool failed: #{block[:content]}"
      end
    end
  end

  puts message.content
  break if message.stop_reason != :tool_use
end
```

The outer condition confirms a user-role message with Array content, and the inner one picks out failed results. The loop ends when no message comes back or when the stop reason is anything other than `:tool_use`.